Five fields describe each candidate supplier in the StockPilot inventory workshop, and they come from two CSV files. `lead_time_days` and `reliability` are held in `/mnt/user/data/suppliers.csv`. `unit_price` and `min_order_qty` are held in `/mnt/user/data/supplier_catalog.csv`, filtered to the SKU (product identifier) being ordered. The fifth field, `supplier_id`, is the key that joins the filtered catalog rows to the supplier file. This filter-then-join procedure forms the first two steps of Anthropic's `supplier-selection` skill.